A developer at a marketing agency maintains scripts around the agency's Files.com site, where the team relies on bundles. Before recommending a Claude integration to colleagues, he wants to check how much bundle work it covers, including recipients and notifications.

The Claude marketplace listing for the Files.com MCP connector, which brings a Files.com site into Claude, shows seven tools with "Bundle" in the name. Three act on bundles themselves: Create_Bundle, Find_Bundle and Delete_Bundle. One adds a recipient: Create_Bundle_Recipient. Three handle bundle notifications: Create_Bundle_Notification, Find_Bundle_Notification and Delete_Bundle_Notification. For the agency, that means bundles and their notifications each have create, find and delete tools in the listing. As with everything the connector does, Claude's work is bounded by the Files.com permissions of the connected account.